**I've always just grabbed the first item of `response.content` as Claude's answer. Is that still safe?**

No, the first block is not guaranteed to be text. A Claude API response from `client.messages.create` holds a list of blocks in `response.content`, each with a `type`, and the list may start with a thinking block. Filter on `type` instead of relying on position.

The Claude Cookbook recipe for summarizing web pages with Claude Haiku (`claude-haiku-5-5`) does it this way in the Anthropic Python library:

```python
response = client.messages.create(model="claude-haiku-5-5", max_tokens=2048, messages=messages)
summary = "".join(block.text for block in response.content if block.type == "text")
```

Here `client` is an `Anthropic()` client and `messages` is your list of messages. The expression joins the text of every text block and skips other block types.